**How to create and assign a Jira Cloud issue**

These steps follow the endpoint reference in the `jira-api` skill of the Jira plugin in anthropics/claude-tag-plugins.

1. List the project's issue types with `GET /rest/api/3/issue/createmeta/{projectKey}/issuetypes`. The result is paginated, with the array under `.issueTypes`.

2. Before creating anything, read `GET /rest/api/3/issue/createmeta/{projectKey}/issuetypes/{typeId}`. Its paginated `.fields` array gives the required and available fields, each as `{key, name, required, schema, allowedValues}`.

3. Find an eligible assignee. `GET /rest/api/3/user/assignable/search` takes `query` plus either `project` or `issueKey`, and `GET /rest/api/3/user/assignable/multiProjectSearch` takes `query` and `projectKeys`.

4. Send `POST /rest/api/3/issue`. The description is written in Atlassian Document Format (ADF), a JSON tree:

```json
{"fields": {
  "project": {"key": "PROJ"},
  "issuetype": {"id": "..."},
  "summary": "...",
  "description": {"type": "doc", "version": 1, "content": [
    {"type": "paragraph", "content": [{"type": "text", "text": "..."}]}
  ]},
  "assignee": {"accountId": "..."}
}}
```

The issue type may be given by `name` or `id`. Other fields include `priority`, `labels`, `components`, `fixVersions`, `parent` (by `key`) and custom fields named `customfield_NNNNN`. The response is `{key,id,self}`. For many issues at once, `POST /rest/api/3/issue/bulk` takes `{"issueUpdates":[{"fields":{...}}, ...]}` and creates up to 50.

5. Change the assignee later with `PUT /rest/api/3/issue/{keyOrId}/assignee`. A user's `accountId` assigns that person, `{"accountId":null}` unassigns, and `{"accountId":"-1"}` assigns automatically.

For other edits, `GET /rest/api/3/issue/{keyOrId}/editmeta` shows which fields are editable on the existing issue, respecting screen configuration.